An owner who wants to share a member-owned Plugin on the Claude Platform has three possible audiences: one member, an RBAC Group (RBAC stands for role-based access control), or all of the organization's members. These three recipients are the ones named in the documentation for List Plugin Shares, the beta organization API endpoint at `GET /v1/organizations/plugins/{plugin_id}/shares` that lists the shares an owner has given.